**On EKS, self-hosted Claude Managed Agents. Deleted a session, and the dispatcher log says nothing about a leftover volume. Does silence mean it's freed?**

Not yet proven. The dispatcher writes its lines about apparently deleted sessions that still have a volume every 5 minutes, so wait 5 minutes and search the log again. If the session still isn't there, ask the cluster directly. On GKE the command is:

```bash
kubectl -n cma get sandboxes -l anthropic.com/session-id=<session-id>
```

Every other cluster, yours included, uses `sandboxclaims` in the volume cleanup commands:

```bash
kubectl -n cma get sandboxclaims -l anthropic.com/session-id=<session-id>
```

An empty result means the volume is gone. If something is listed, carry on with the manual cleanup, whose next step is confirming with the server that the session really is deleted before you remove anything.